The sandbox in a Claude Desktop Code session limits shell commands, but four kinds of process stay outside it even where it is running: hooks that run a command, local (stdio) MCP servers, Claude Code mods, and other processes that Claude Code starts. Each of them can contact hosts missing from `allowedEgressHosts` (the network allowlist), change files beyond the folders in `allowedWorkspaceFolders`, and read files that `blockReadsOutsideWorkingDirectories` hides from shell commands.